**Q: Server-side knob for the 10-minute stream cutoff? Self-hosted Claude Managed Agents, just upgraded from 0.16.0.**

It's `limits.event_stream_idle_timeout`. Releases after 0.16.0 close an event stream when 10 minutes go by with no event, and the client receives no error even though the turn might still be running. Raising this setting gives quiet streams more time.

Use it as a temporary measure. The lasting fix is in your clients, which should reconnect after a close and list past events to recover what they missed. That logic is needed for another case too: releases after 0.17.0 close a stream 1 minute after a single sign-on token expires, again with no error.